**Workspace ID option name per language? And is it ever optional? (Claude Models on Google Cloud, Anthropic managed.)**

For the beta SDK client of Claude Models on Google Cloud (Anthropic managed), the names at client creation are:

| Language | Option |
| --- | --- |
| Python | `workspace_id` |
| TypeScript, PHP | `workspaceId` |
| Go | `WorkspaceID` |
| Java | `.workspaceId()` |
| Rust | `.workspace_id()` |
| C# | `GoogleCloudClientOptions.WorkspaceId` |

A value passed this way overrides the `ANTHROPIC_GOOGLE_CLOUD_WORKSPACE_ID` environment variable.

If neither is present, the client raises an error unless you set the base URL. Certain routes also need no workspace ID at all: the organization-level routes under `/v1/organizations/`, the user profile routes under `/v1/user_profiles`, and the routes under `/v1/compliance/`.